**How Message Threads are stored**

A message thread is a conversation that the Claude Messages API keeps on the server between requests, in beta under the `message-threads-2026-08-12` header. The API holds the thread in memory, encrypted under a server-managed key, and never writes it to durable storage. It deletes the thread no more than 1 hour after its last use. Expiry comes sooner: a thread expires 5 minutes after its last request. No API exists to list, read or delete one.